SWE-bench Pro gave Anthropic a workload where the output cap, the token limit on a turn, made no difference to the score. On August 26, 2026, Claude Fable 5.1 ran at its default effort on a 100-problem stratified subset, once with a 16,384-token cap and once with a 64,000-token cap, and solved 94 problems each time. These are single runs per cap, and the subset's scores are not comparable to scores on the 482-problem set it was drawn from.